**I heard Carta Healthcare got faster with Claude but had to accept lower data quality. Is that right?**

No. Anthropic's case study on Carta Healthcare reports the opposite: Carta used Claude to reduce clinical data abstraction time by up to 66% while improving data quality. Clinical data abstraction means extracting the answers that clinical registries need from hospital documentation. The 66% figure is an upper bound, stated as "up to," so it is not the reduction for every case. Cost savings on abstraction work are given as "+50%." The same case study credits Claude with enabling Carta to process clinically complex questions that had previously been impossible to automate.